**Network blips and resumed conversations under Claude Code Remote Control**

If one Claude Code on a machine still holds Remote Control and the conversation is resumed, control is not silently taken away; to move it, run `/remote-control` there. This behavior dates from Claude Code 2.1.232, released on August 13, 2026. A brief network interruption also became less costly in that version, since Remote Control began attempting to reconnect for roughly 30 minutes.